**How much of a Claude reply's output was thinking**

Splitting a Claude API reply's output tokens into thinking and the rest takes one nested field of the reply's token counts. The Python code in the Claude Cookbook's latency notebook guards the lookup, falling back to 0 if the details object is missing, and its timing helper labels the result "of which thinking" beside "output tokens". The field it reads is `thinking_tokens`, found under `output_tokens_details` on the message's `usage` object.

```python
details = getattr(message.usage, "output_tokens_details", None)
row = {
    "output tokens": message.usage.output_tokens,
    "of which thinking": details.thinking_tokens if details else 0,
}
```